**Is it true the Cloudinary plugin for Claude handles background swaps, doc lookups and automation, not only uploads?**

That is correct, and the plugin's listing in the Claude plugin marketplace gives an example request for each. For editing, it shows "Remove the background from my hero image and replace it with a gradient". For documentation, it shows "Show me the Cloudinary docs for video transcoding options". For automation, it shows "Set up a Mediaflow to auto-optimize images on upload", where Mediaflows are Cloudinary's automated media workflows. The Mediaflows server requires manual API key setup, while the Cloudinary account itself is connected through OAuth.